Within one week of a pilot launch, staff without technical roles were already using Claude Code. At the same university, the time needed to prepare data for AI projects dropped from three months to six weeks between the first implementation and the second. Both results were reported by Anthropic in its customer case study on Syracuse University's deployment of Claude.